**Null budget syntax across the Managed Agents SDKs and CLI**

A null `budget` in a session update removes the budget from a Claude Managed Agents (beta) session for good, since a removed budget can't be re-added. Each client spells the null differently.

| Client | Form |
| --- | --- |
| Python | `budget=None` |
| TypeScript | `budget: null` |
| Ruby | `budget: nil` |
| Go | `Budget: param.NullStruct[anthropic.BetaManagedAgentsBudgetLimitParam]()` |
| Java | `.budget(Optional.empty())` |
| C# | `Budget = null` |
| PHP | `requestOptions: ['extraBodyParams' => ['budget' => null]]` |
| CLI | `--budget null` |
| Rust | `.budget(Nullable::Null)` |